**HIPAA readiness, BAA, EFS: which of these actually exclude each other?**

On Claude Models on Google Cloud (Anthropic managed), the conflict is between HIPAA readiness and Enterprise Frontier Safeguards (EFS, in beta). An organization with HIPAA readiness turned on can't get EFS. A company that handles protected health information (PHI) runs those workloads in a separate organization with HIPAA readiness on.

The Business Associate Agreement (BAA) is a different matter. HIPAA readiness needs a BAA with Anthropic, and that BAA rules out EFS on two other platforms. On this Google Cloud platform, though, a BAA alone doesn't keep you from using EFS. It also doesn't cover EFS, so PHI must stay out of any EFS workspace.